**The Validation Checklist for slash commands**

The "Validation Checklist" in the plugin-dev frontmatter reference is meant to be run through before committing a Claude Code slash command. It has six items about the file's YAML frontmatter. The YAML syntax is valid, with no errors. The description is under 60 characters. `allowed-tools` uses the proper format. `model` is a valid value if it is specified. `argument-hint` matches the positional arguments. `disable-model-invocation` is used appropriately.